At an architecture firm, the office manager, Hélène, has been walking from desk to desk to enter Claude settings on each computer. She wants one place online to keep them, and she has no wish to run a server.

The Enterprise Admin Console does this for Claude Desktop on third-party (3P). With the console, the configuration lives in the organization's settings on claude.ai, which Anthropic hosts. Delivery follows the person: each user signs in with their work account, and the app downloads the settings that apply to that user.

Hélène therefore enters the firm's values in the console, and asks each architect to open Claude Desktop and sign in with a work account. The keys she sets are those in the configuration reference, the same ones used when configuration is kept on the device.